Plan review in Claude Cowork is the step in which a user examines Claude's plan for a delegated task. Its timing comes before Claude makes changes on the user's machine, so the user sees the intended approach first. Cowork is the product where Claude takes on complete tasks and works directly with local files, connected tools and the browser, and reviewing the plan counts among its basics.